A laundromat operator generates its configuration from a spreadsheet, with one entry for every site's machine-status server that Claude can query. After an acquisition added two dozen sites, the log started reporting `exceeds limit 100`.

The message comes from the tunnel client of an MCP tunnel in Claude Enterprise, and it refers to the route limit. A route is the entry that ties a subdomain in a connector URL to an MCP server's internal URL, so one route per site adds up quickly. There are three ways to resolve it:

- Remove routes, such as those for sites that have closed.
- Move some routes to another tunnel, for instance those for the newly acquired sites.
- Ask your Anthropic account team about the route limit.

A second tunnel counts toward the organization's limit of 10 tunnels.